The owner of a bicycle repair and parts shop wants a sales bot but has no idea what to call it or how it should greet people. He also worries that something will go live before he has read it.

With the MyChatBot connector, he points Claude at his shop's website. Claude drafts the AI sales agent from it: a name, a greeting, and a description of how it should sell. Claude then shows him a single card with the draft for approval. MyChatBot's listing says that nothing is created until the user says so, which means the draft stays a draft while he reads it. Once he approves the card, the agent is created.